**A ZDR status with one caveat**

Claude Platform marks features by whether they are eligible for ZDR, short for zero data retention. The feature that lets Claude reason through a request ahead of its reply is marked eligible, with a note attached that Covered Models are subject to restrictions. Both the eligibility and that note belong to thinking, so the two should be read together.